**Q: Brief burst of 401s from `POST /v1/oauth/token` on the Claude API, gone within a minute, nobody changed our federation rule. What causes that?**

Check whether your identity provider rotated its signing key at that moment. For Workload Identity Federation issuers in `discovery` or `explicit_url` mode, Anthropic caches the JWKS, the set of public keys it fetched to verify JWT signatures. If the provider publishes a new key and signs with it immediately, exchanges of those tokens can fail with a signature error for up to 1 minute while the cache refreshes.

Publishing new keys at least 15 minutes before first use avoids the window. Issuers in `inline` mode behave differently: they have no automatic refresh, so failures continue until you update the keys.